**Q: I know localStorage is a bad place for my Zoom App's OAuth tokens, but sessionStorage or a cookie is acceptable, right?**

Neither one is acceptable. The Zoom Apps security guide in the partner-built Zoom plugin (`anthropics/knowledge-work-plugins`) treats all three the same way: "Never store tokens in the frontend (localStorage, sessionStorage, cookies)." OAuth tokens for a Zoom App belong on the server, in a store such as Redis, an encrypted session, Firestore or DynamoDB, or an encrypted database. The rule also appears in the guide's Marketplace security review checklist, as "Tokens stored server-side (never in frontend)".